**Choosing a Node.js version and caching dependencies in the Claude Code Base Action**

Unless told otherwise, the Claude Code Base Action (`anthropics/claude-code-base-action@beta`) uses Node.js '18.x'. Moving to another release, for instance 20, is done by setting an environment variable on the step, named `NODE_VERSION`. Dependency caching for Node.js is off by default and is meant for projects that have lock files; it is switched on through the `use_node_cache` input, whose default is `'false'`.

```yaml
env:
  NODE_VERSION: "20.x"
```